Half the lines in Lars's instruction file start with ALWAYS or NEVER. He is an IT administrator who wrote them so an agent would draft onboarding checklists for new hires, and his tests show the rules being followed unevenly.

When iterating on an Agent Skill, the guideline is to explain the why. Reasoning-based instructions in the form "Do X because Y tends to cause Z" work better than rigid directives like "ALWAYS do X, NEVER do Y", since models follow instructions more reliably when they understand the purpose. Lars could replace "ALWAYS list account setup first" with "List account setup first, because later steps tend to stall when the new hire can't log in." If he asks an LLM to propose revisions to `SKILL.md` from his eval results, he should include this guideline in the prompt.